When a user wants a website to live at its own address, they may ask Claude "is this name available", "I want a proper link", "get a domain" or "use my own domain". The WeInc plugin directs such requests to the item called own-domain. Checking and connecting one's own domain is among the abilities that WeInc claims for the plugin on its Claude marketplace page.